Two spend limits cannot share the same scope and period in an Anthropic organization, since only one is kept for each pair. This matters when Terraform is applied against a pair that already has a limit: the existing limit is taken over and given the configured `amount`, and it is deleted when the Terraform resource is destroyed. The resource that behaves this way is `anthropic_beta_spend_limit` in the Anthropic Terraform provider, matched on its `scope` and `period` arguments.